A lawyer who has just left a large firm to open his own practice hopes the software will tell him how to rate risk, so he plans to accept every suggestion during setup. The cold-start-interview skill of the litigation-legal plugin, in Anthropic's claude-for-legal repository, says plainly that this is not its job. Among the things it does not do, it lists deciding the framework for the user: "Defaults are starting points; the user's judgment is the actual content." During the interview Claude offers defaults and captures freeform overrides, which go into the practice profile, the file of setup answers. He should treat each default as a draft and replace it wherever his own view differs.